Marcus is a defense-side associate with an argument section due to a senior partner. His earlier drafts came back marked up for the same reasons: facts without citations, a paragraph that wandered away from the team's theory of the case, and phrasing that didn't sound like the firm.

The /brief-section-drafter skill in the Litigation Legal plugin for Claude Cowork is made for this task. It drafts a brief section in house style, consistent with the case theory, with every fact cited, every case checked and every argument tied to the theory. Marcus adds the plugin, provided it is available to him, and runs /brief-section-drafter. Each citation in the result is tagged with the research source it came from, and material from model knowledge alone is flagged [verify], which he confirms before passing the draft along.